The same thinly evidenced element means different things depending on posture. A defendant can aim a motion for summary judgment (MSJ) or a directed-verdict motion at it, because the plaintiff must prove every element and "a gap is a defense." A plaintiff should close it before the next motion, or it defeats plausibility under Iqbal/Twombly, the MSJ opposition or the trial case. Pre-discovery, it directs depositions, document requests and interrogatories that either make the element `supported` or confirm `none`. These three framings make up the civil gap list of the `claim-chart` skill in Anthropic's claude-for-legal litigation-legal plugin.